**Q: Can Claude Cowork send me a weekly list of what our /ask-the-company skill failed to answer, even with my laptop shut?**

A scheduled task handles the weekly list, but not with the laptop shut if the task uses a folder on your computer. In that case, keep the computer on and awake with the Claude desktop app open so Claude can access the folder.

To create the task, open Scheduled in the sidebar or ask Claude:

```
Set up a scheduled task for every Friday at 4pm: list the questions /ask-the-company couldn't confidently answer this week, group them by topic, and write them to Platform/ask-company/gaps-<week>.md with a suggested owner for each.
```

The resulting gap report shows your platform team what to fill in.